**To stop my agent from doing something destructive with a tool, I was planning to check things in `PostToolUse`. Is that the right Claude Agent SDK hook?**

Choose `PreToolUse` for that. Both are hook events, points in the lifecycle at which the Claude Agent SDK calls your function, and they differ in timing.

`PreToolUse` fires before a tool runs. Its common uses are blocking dangerous operations and validating inputs, which is the check that you describe.

`PostToolUse` fires after a tool returns, so the tool has already run by the time your hook is called. It is commonly used to transform results or to trigger side effects. Put a guard on a risky call in `PreToolUse`, and reshape the output of a finished call in `PostToolUse`.